Less manual work, new ways of working, and upskilling in new areas are among the potential benefits that people and organizations can capture by learning to use AI, while also mitigating some of its risk. Such learning also lets people get more done and decide, with better information, how AI should appear where they live and work. The urgency grows as model intelligence evolves. These are Anthropic's arguments, set out on August 20, 2026 in the post explaining why it was launching Claude Academy.